A developer writing a service to judge Claude prompts should expect an HTTPS `POST` whose body carries the conversation transcript. Anthropic sends it to the endpoint that the Claude Enterprise organization has configured, each time a user submits a prompt on a governed surface. The service, called the AI security server, has a limited window for evaluating the content and answering allow or deny: 5 seconds, unless the organization has configured a different verdict timeout. This exchange of request and verdict is the core of Inference hooks.